**Two ways to run Claude through a Google Cloud project**

A Google Cloud project can reach Claude through either of two offerings, and they differ in who operates the service. With Claude Models on Google Cloud (Anthropic managed), Anthropic runs the Claude API. With Claude Models on Google Cloud (Google managed), Google runs the Claude models inside Agent Platform, which is part of Google Cloud.

The account setup differs too. The Anthropic managed offering comes with a new Anthropic organization for your project. The Google managed offering has no Anthropic organization at all. It requires instead that the Agent Platform API, `aiplatform.googleapis.com`, be enabled on the project.

Rate limits follow the operator. Anthropic manages them on the Anthropic managed offering, and Google Cloud manages them on the Google managed offering.

Billing has one thing in common and one difference. Whichever offering you use, the charges show up on your Google Cloud bill. They arrive by different routes, though. Anthropic managed usage is billed through Google Cloud Marketplace, while Google managed usage is billed by Google Cloud as Agent Platform usage.

Administration happens in different consoles as well. In the Google Cloud console, the first offering is the option labeled **Anthropic managed**, and you manage it in the Claude Console at `platform.claude.com`, which you open from the Google Cloud console. The Google managed offering appears as Claude models in Model Garden, and its management console is the Google Cloud console itself.